Every month a bookkeeper at a landscaping firm pulls a Google Sheets workbook with twelve tabs out of Drive as comma-separated text, and every month only January's tab arrives. The cause is documented in the Google Drive API v3 reference of the google-drive-api skill, in Anthropic's claude-tag-plugins repository: when `files.export` converts a Google Sheet to `text/csv`, it returns the first sheet only.

The reference attaches that first-sheet note to CSV and lists five other targets for Sheets: `text/tab-separated-values`, `application/pdf`, `application/zip` (HTML), `application/vnd.oasis.opendocument.spreadsheet` and `application/vnd.openxmlformats-officedocument.spreadsheetml.sheet` (.xlsx). The target goes in the required `mimeType` parameter, and an export is capped at 10 MB. The bookkeeper can request an Excel file instead:

```
GET /files/{fileId}/export?mimeType=application/vnd.openxmlformats-officedocument.spreadsheetml.sheet
```